A senior developer, told that his company may replace its phone app outright, asks how long such a job can take and what his working day would look like. etoro's experience in 2026 is one data point, reported in Anthropic's case study. The trading and investing company rebuilt its entire mobile app on a modern React Native stack in months instead of years, and most of the new code was written with Claude Opus 4.8. A small hybrid team of engineers and Claude shipped the complete replacement on time. CEO Yoni Assia called it the best app etoro has built. On the daily work, he said, "Engineers spend their day directing and reviewing instead of typing," adding, "and we were able to do a full rebuild in months instead of years."